**Testing whether an agent keeps what it needs**

One migration test for a long-running agent is to check that information from early tool calls, such as a file it read at the start, gets saved in time. The test matters on Claude Sonnet 5.6 because old tool results can be cleared with no advance warning to the model, while Claude Sonnet 5.5 is warned before the clearing happens. It applies to applications that use context editing, the beta feature that does the clearing.